**Q: One regex isn't enough for what I want. Can a hookify rule look at both the file path and the text being added?**

Yes. For rules with multiple conditions, the hookify plugin uses a `conditions` list in the frontmatter instead of a single `pattern`. Each condition has a `field`, an `operator` and a `pattern`. The `/hookify` command's template covers this case:

```markdown
---
name: {rule-name}
enabled: true
event: file
conditions:
  - field: file_path
    operator: regex_match
    pattern: \.env$
  - field: new_text
    operator: contains
    pattern: API_KEY
---

{Warning message}
```

The rule uses `event: file`. Its first condition applies `regex_match` to `file_path` with the pattern `\.env$`, and its second applies `contains` to `new_text` with the pattern `API_KEY`.